A chat delete in the unified Claude experience removes almost all files that Claude gave the user, with two exceptions that Compliance API callers in Claude Enterprise organizations should know. A file stays if another chat or project in the organization uses it. Separately, files that Claude gave before October 8, 2026, can remain no matter how the chat is deleted. Delete file removes such a file when given its `claude_file_` ID, which has to be collected while the chat still exists.